**The EFS bucket's contents: how each kind is protected, noticed and declared**

A platform that offers Enterprise Frontier Safeguards (EFS, beta) on Claude models on Google Cloud owns the Cloud Storage bucket where retained data lands. Created with `contents = "records_transcripts_cases"`, the bucket holds records (encrypted copies of prompts and responses), Safety Cases, and readable text copies of flagged prompts and responses.

**Protection.** A platform may supply its own encryption key, though it need not. That key gives control over the encrypted records: disabling it cuts off access to them, and end customers' requests stop as well. Safety Cases and the readable copies fall outside the key's reach, because they use the bucket's own encryption.

**Noticing.** So that no Safety Case to review and no Safety Notice is missed, every EFS bucket should have Pub/Sub notifications. With `pubsub.googleapis.com` enabled in the bucket's project, the same command runs for two prefixes:

```bash
for prefix in review-cases/ review-notices/; do
  gcloud storage buckets notifications create gs://YOUR_BUCKET \
    --topic=efs-cases --event-types=OBJECT_FINALIZE \
    --object-prefix="$prefix" --project=BUCKET_PROJECT_ID
done
```

**Declaring.** Creating a bucket or key in Google Cloud is followed by telling Anthropic to use it, through the data controls API. The call takes the number of the project that calls Claude, each region's bucket name and project number as Terraform's output gives them, and the key ID for each region. The choice made about protection shows up here: without a key of its own, the platform leaves the customer-managed encryption key (CMEK) settings out of the call.